# Which field of `claude plugin list --json` answers your question?

Claude Code prints one JSON object per plugin installation. Choose the field by what you need to know, and check its conditions, since these fields appear only when they apply.

**Where does the plugin load from?** Read `installPath`, which is absent for built-in plugins. One exception applies: when sessions load a plugin in place from its marketplace's folder, `readFromFolder` gives the plugin's source directory inside that folder.

**Which version was loaded from that folder?** Use `folderVersion`, which can differ from `version`. It is absent when the plugin didn't load or declares no version. Both folder fields need v2.1.289 or later.

**When was it installed or last updated?** Marketplace installs carry the ISO timestamps `installedAt` and `lastUpdated`.

**Which project owns the install?** See `projectPath`, present at `project` and `local` scope only.

**Do the project's shared settings turn it on?** For marketplace installs on v2.1.285 or later, `projectEnabled` reflects the shared `.claude/settings.json`.

**Does it bring MCP servers?** A marketplace-installed plugin's MCP server definitions are in `mcpServers`, when it has any. Beside that field, `mcpServerNamespace` (v2.1.335 or later) is the `<plugin-name>` part of each `plugin:<plugin-name>:<server-name>` server name.

**Does it have options to set?** On v2.1.285 or later, `hasUserConfig` is `true` when the plugin loaded and its manifest declares `userConfig` options. Absence is ambiguous, because a plugin that failed to load also lacks the field.

**Does my organization require it?** For a plugin synced from claude.ai, `requiredByOrganization` is present and `true` in that case, on v2.1.335 or later.